After a media company restricted outbound traffic for its transcript-editing agents on Azure Kubernetes Service (AKS), sandbox pods stopped starting. The `worker` container logged `refusing to start: this pod can still reach 169.254.10.10`.

That address belongs to LocalDNS, a DNS proxy on each node that AKS might turn on automatically. A self-hosted Claude Managed Agents sandbox that can reach it doesn't start in the `closed` or `gateway` egress mode. It must be off in every pool that can run sandboxes or the egress gateway.

The engineer saves Microsoft's LocalDNS configuration template as `localdns.json` and sets its top-level `mode` to `Disabled`. New pools take `--localdns-config ./localdns.json` on `az aks nodepool add`. For an existing pool:

```bash
az aks nodepool update --resource-group my-group --cluster-name my-cluster --name mypool \
  --localdns-config ./localdns.json
```

The update reimages the nodes, stopping running commands but keeping `/workspace` files.